Getting rid of outdated tool results in a Claude API agent begins with the beta client path: call `client.beta.messages.*` and enable `context-management-2025-06-27`. That is the beta for context editing, the feature that prunes stale content. Next, add a strategy under `context_management.edits` whose type is the one for tool results:

```json
{"type": "clear_tool_uses_20250919"}
```

Before relying on it with Claude Opus 5.6 or Claude Sonnet 5.6, remember that these two models are not alerted that a clearing is coming. Check that they save necessary details to memory beforehand; the alternative is to put the tool in `exclude_tools`.